**Okta SSO/SCIM email mismatch: which Claude plans it affects**

The Okta SSO/SCIM email mismatch, in which Okta's SCIM provisioning and its single sign-on (SSO) send Claude different email values for the same person, affects two kinds of organizations: Claude Enterprise plans and Console organizations, in both cases when SCIM provisioning is in use. Claude Team plans fall outside the scenario because SCIM provisioning isn't available on them.